**The valuation bridge in the initiating-coverage skill**

The valuation-methodologies reference of the initiating-coverage skill, part of the equity-research plugin in Anthropic's anthropics/financial-services repository, reconciles its three methods in a valuation bridge. This single framework shows discounted cash flow (DCF), trading comps and precedent transactions, each with its enterprise value, equity value, price per share and weight. Each price per share is multiplied by its weight, and the results are summed into a weighted-average price. In the illustrative example, DCF at $42.00 is weighted 50%, trading comps at $45.00 are weighted 30%, and precedent transactions at $48.50 are weighted 20%, giving $44.20.